**Q: Our district is weighing MagicSchool. Have any real districts reported results from using it?**

Anthropic's case study on MagicSchool, the Claude-powered K-12 AI copilot, cites two districts. Aurora Public Schools in Colorado reported significant advancements in state performance ratings, and the schools showing the greatest improvements had high concentrations of MagicSchool users. Separately, a large district partner in South Carolina, which the case study leaves unnamed, called MagicSchool "the single most powerful tool that's ever been launched in our district." The case study links better student outcomes to the time teachers save, and founder Adeel Khan explains, "When teachers get their time back, we trust teachers to repurpose it effectively."